**Q: We use Claude in a bunch of places: chat, Claude Code, Cowork, the Office apps. Can I see where a particular skill gets used, or is it all lumped together?**

You can see it per surface. Every row from the Claude API's Get Skill Usage endpoint (`GET /v1/organizations/analytics/skills`) breaks usage out in nested objects: `chat_metrics`, `claude_code_metrics`, `cowork_metrics`, `office_metrics` and `chat_cowork_unified_metrics`.

The last object covers use recorded while members had Chat and Cowork unified turned on, which means Cowork's features inside claude.ai chat. It is omitted from the response where Chat and Cowork unified is not available, so your code should handle a missing key. The endpoint is available on a Claude Enterprise plan and requires an API key with the `read:analytics` scope.